# How to collect what a Zoom Meeting SDK bot needs before joining

These steps follow the Linux Meeting SDK bot guide in the partner-built Zoom plugin of anthropics/knowledge-work-plugins. The bot makes two Zoom REST API calls and then passes their results to the SDK.

**1. Fetch the meeting details.**

```bash
curl "https://api.zoom.us/v2/meetings/{meetingId}" \
  -H "Authorization: Bearer YOUR_ACCESS_TOKEN"
```

Keep the meeting number, password and start time from the response. Abort if the REST API call fails, since the bot cannot proceed without meeting info.

**2. Request an OBF token.** OBF stands for "on behalf of": the bot joins on behalf of a Zoom user. This call is a POST.

```bash
curl -X POST "https://api.zoom.us/v2/users/{userId}/token?type=obf&ttl=7200" \
  -H "Authorization: Bearer YOUR_ACCESS_TOKEN"
```

The response has two fields, `token` and `expire_in`, and the example response shows `expire_in` as 7200.

**3. Put the values into the join parameters.** In the C++ example, `meetingService` points to an `IMeetingService`, and the OBF token goes into `app_privilege_token`.

```cpp
JoinParam joinParam;
joinParam.userType = SDK_UT_WITHOUT_LOGIN;

JoinParam4WithoutLogin& param = joinParam.param.withoutloginuserJoin;
param.meetingNumber = meetingNumber;
param.userName = botDisplayName.c_str();
param.psw = password.c_str();
param.app_privilege_token = obfToken.c_str();  // OBF token

SDKError err = meetingService->Join(joinParam);
```

**4. Plan for a wait.** The guide marks one constraint as critical. The user whose OBF token the bot holds is called the owner, and the bot cannot join until that owner is present in the meeting. Holding a token is therefore not enough, and the guide treats join retry logic as essential.